**Two edits needed when a Models call uses a beta**

Looking up Claude models with a beta header involves two changes on API version `2026-10-21`. First, the call moves: `betas`, C# and Go's `Betas`, and Java's `.addBeta()` are no longer accepted by the non-beta Models methods. Second, the result type differs, so code typed as `ModelInfo` (Ruby: `Anthropic::ModelInfo`) now receives `BetaModelInfo` (Ruby: `Anthropic::Beta::BetaModelInfo`). The destination is the same method name on the beta namespace, spelled `client.Beta.Models` in C# and Go, `client.beta().models()` in Java, `$client->beta->models` in PHP, and `client.beta.models` in the other SDKs.